Priya, an Owner of her company's Claude organization, has a colleague moving off the payments team. For months he picked the model and managed credentials for Claude in the team's Slack channel, and she wants to end that without disturbing his other permissions.

He is a channel manager in Claude Tag, Claude's Slack app: someone allowed to configure specific assigned channels. To remove him, Priya opens the channel's page under **Claude's access > Channels** and selects **Add managers**. The current managers appear first, each with a check mark. Selecting a member she added directly removes that member, and selecting a group she added removes the group.

Her colleague keeps his access level and any other custom roles he holds. The manager cards (**Default model**, repositories, and access bundles) disappear for him from the channel's Configure page on claude.ai.